`devexpress-reports-blazor` is the Blazor skill in Dx Reporting, a DevExpress XtraReports plugin listed in the Claude marketplace. Its purpose is to add, configure and fix DevExpress report viewers and the Report Designer in Blazor apps. The listing names three kinds of Blazor app, Interactive Server, WebAssembly and Auto, and components including `DxReportViewer`, `DxDocumentViewer` and `DxReportDesigner`.